The ic-memo skill in Anthropic's anthropics/financial-services repository says that investment committee (IC) memos should be factual and balanced, presenting both the bull case and the bear case honestly. It also warns against playing down risks, and gives its reason in these words: "Don't minimize risks. IC members will find them anyway; credibility matters".